Short names such as `Anthropic::Streaming` and `Anthropic::BedrockClient` in the `anthropic` Ruby gem are aliases. They come from shim files directly under `lib/anthropic/`, in these two cases `streaming.rb` and `bedrock.rb`, alongside `vertex.rb`, `aws.rb`, `bedrock_mantle.rb`, `google_cloud.rb`, `foundry.rb`, `input_schema.rb` and `mcp.rb`. Anyone adding a public helper supplies such a shim, Sorbet (rbi) and RBS signatures, and an entry in `helpers.md`. The hand-written features that the shims point at live in `Anthropic::Helpers::*`.